An inventory tool that Aisha made for warehouse supervisors uses glossy, multicolored pictograms as its only controls. A new supervisor opened it in Claude and couldn't guess whether the orange box symbol meant "reorder" or "archive."

Since the tool is an MCP App, an interactive interface shown inside a Claude conversation, Claude's design guidelines say how its icons should look and work. Icons should be monochromatic and outlined, and they should match the host's icon color tokens, which are the color values Claude provides to the app. They should also support understanding rather than be essential to it, so a user who can't interpret a symbol can still use the app.

Aisha replaces the pictograms with single-color outlined icons, colors them with the host's icon tokens, and puts the words "Reorder" and "Archive" beside them so the meaning doesn't depend on the picture.